**Telling where an MCP server was defined**

To learn where an MCP server's definition came from in a TypeScript Agent SDK session, inspect the init message (`SDKSystemMessage`). Alongside each server's `name` and `status`, the entries of its `mcp_servers` array can include that origin in an optional property called `source`. It uses the same set of values as `McpServerStatus`'s `source`. Agent SDK v0.3.274 is the earliest release that supports the property.

```typescript
import { query } from "@anthropic-ai/claude-agent-sdk";

for await (const message of query({ prompt: "Hello" })) {
  if (message.type === "system" && message.subtype === "init") {
    for (const server of message.mcp_servers) {
      console.log(server.name, server.status, server.source);
    }
  }
}
```